**Q: I always figured an LLM moderator would be a black box that rules however it likes. Why would Claude suit a platform that cares about fairness?**

Two capabilities address that concern. For consistency, Claude's advanced reasoning lets it interpret complex moderation guidelines and apply them uniformly, which helps ensure fair treatment of content and reduces the risk of inconsistent or biased decisions that can undermine user trust. For transparency, Claude can generate detailed and coherent justifications when you want to give users or regulators clear explanations of a moderation decision, supporting trust and accountability. A need for consistent policy decisions and a need for interpretable reasoning both count as key indicators for choosing Claude over traditional ML or rules.